When porting a sample Security posture detection query to your SIEM (security information and event management system), sort each name into one of three kinds. It may be a field that the Compliance API Activity Feed delivers, like `created_at` or `organization_uuid`. It may be your own list or alias, like `allowed_user_ids`, the `user_id` values of the people who manage attestations. Or it may be the moment you stored the activity, which the samples call `stored_at`.